Sensor readings for a greenhouse-monitoring product live behind one address, `api.example.com`. The developer's Claude agent must reach it, and as a workaround he has been copying the readings into files by hand because he wants the network access kept narrow.

A cloud environment in Claude Managed Agents (beta, header `anthropic-beta: managed-agents-2026-04-01`) can permit that host by name. The `networking` object inside `config` can be `{"type": "limited", "allow_package_managers": true, "allow_mcp_servers": true}`, and specific hosts are permitted by listing them in `allowed_hosts`. The body for `POST /v1/environments` becomes:

```json
{
  "name": "restricted-env",
  "config": {
    "type": "cloud",
    "networking": {
      "type": "limited",
      "allow_package_managers": true,
      "allow_mcp_servers": true,
      "allowed_hosts": ["api.example.com"]
    }
  }
}
```

The network type stays `limited`, and `allowed_hosts` is an array that sits beside the two boolean flags. Sessions that should use these settings name this environment in `environment_id`.